A search analyst at a travel company gets a weekly traffic summary from an AI tool, but it covers every country and buries the changes that matter. Austin Lau, growth marketing lead at Anthropic, described how he avoids this in his June 3, 2026 article "Best practices for getting started with Claude Cowork." Claude Cowork is the workspace in the Claude desktop app where a user delegates multi-step tasks. For his Google Search Console reporting, Lau tells Claude what to focus on: compare the last seven days with the prior seven, filter to specific countries only, flag anything that moved meaningfully, and write the report in the template he wants. Once it is written, he can tweak anything or ask Claude follow-up questions. The analyst can give the same four kinds of instruction, naming her own markets and her team's report template.